Latency for Claude means the time the model takes to process a prompt and generate an output. Various factors can influence it. The size of the model is one, and the complexity of the prompt is another. The underlying infrastructure also plays a part, both the infrastructure supporting the model and the infrastructure supporting the point of interaction.